**Bringing our own CA to a Claude Enterprise MCP tunnel keeps the key away from people with cluster access, unlike the setup token. Correct?**

No, both options put the certificate authority (CA) key in the deployment. With "Your own CA", you load `ca.key` into the `tunnel-ca` Secret. With "Setup token", the setup component runs first during the install and writes its CA and the proxy's server certificate into the `mcp-tunnel` Secret. Either way, on Kubernetes, whoever can read Secrets in the tunnel's namespace can read the CA key.

"Your own CA" is meant for deployments that can't have a setup token or can't reach `api.anthropic.com`. When the CA key must stay out of the deployment, choose "Your own server certificate".